**If I lower `scheduler.max_concurrent_turns` to 8 on a small self-hosted Claude Managed Agents server, how many turns can really run in parallel?**

The server can run 8 turns plus 4 subagent turns. It keeps extra slots for subagent turns alone, equal to a quarter of the setting but never fewer than `4`. A quarter of 8 is 2, so the floor of 4 applies. At the default of `128`, the same rule gives 128 turns plus 32 subagent turns.

Workflow agents have a separate limit of the same size as the setting, which is 8 in your case.

The limit is per server, works only with `store.backend: postgres`, and has a minimum of `1`. Its environment variable is `CMA_SCHEDULER__MAX_CONCURRENT_TURNS`.